Before the server of Claude Code's Discord channel plugin has ever run, its state directory may be missing. The `/discord:configure` skill reads an absent file as a sign that the channel is not configured, which it does not count as an error. Without an access policy file, the plugin's defaults are an empty allowlist and this DM policy:

```
dmPolicy: "pairing"
```

The policy file is `access.json`, and the bot token is stored as `DISCORD_BOT_TOKEN` in `.env`. Both files belong under `~/.claude/channels/discord/`.